**Hevy in the Claude Marketplace**

Hevy is a mobile app for tracking gym workouts. A person using it can log the exercises they perform along with sets, reps and weights, build workout routines, and follow their progress over time. The Claude marketplace carries a Hevy plugin at claude.com/marketplace/plugins/hevy, where an "Add to Claude" button appears beside the app's description.

The listing describes two uses for Hevy in Claude. One is creating new training material. A user can ask Claude to build routines and training programs, and Claude can save them directly to the user's Hevy account. The listing's sample request for this reads: "Build me a 4-day split to get jacked this summer in Hevy".

The other use concerns workouts that have already been done. Claude can analyse the user's Hevy workout history and give personalised feedback. The listing illustrates this with the question "Based on my past 20 workouts on Hevy, what tips can you give me to improve?"

These two uses line up with what the app itself does. Hevy lets people build routines, and with the plugin Claude can build them on request and save them to the account. Hevy also lets people log workouts and track progress, and with the plugin Claude can analyse that history. The listing's short summary covers both in one line: "Analyse your workouts, build programs and save them to Hevy."